**My Agent Skill covers several use cases. Can I add a separate description for each?**

No, a Skill has exactly one `description` field, so all the use cases must fit into it, within 1,024 characters. That field carries a lot of weight in selection: Claude relies on it to pick the right Skill when there may be 100+ available. Give it enough detail for Claude to work out when this Skill is the one to choose, and list each capability and trigger there. Step-by-step procedures, code and other implementation details belong in the rest of `SKILL.md`, below the frontmatter.